To reach Claude Opus 5.5 from PHP on Amazon Bedrock's `bedrock-mantle` endpoint, a developer needs a client that is set to an AWS region and a request that names the model with its Bedrock ID. The token limit is written in camel case, as `maxTokens`. The class that does this is `MantleClient`, imported from the `Anthropic\Bedrock` namespace, and the last line below echoes the reply's first text block.

```php
use Anthropic\Bedrock\MantleClient;

$client = new MantleClient(awsRegion: 'us-east-1');

$reply = $client->messages->create(
    model: 'anthropic.claude-opus-5-5',
    maxTokens: 1024,
    messages: [
        ['role' => 'user', 'content' => 'Suggest a name for a bakery.'],
    ],
);

echo array_find($reply->content, fn ($block) => $block->type === 'text')->text;
```